After a rebrand, a furniture retailer's developer edits the manifest of its store-support plugin, changing the name, and the next upload fails with `400`. A later attempt that accidentally bundles product videos fails with `413`.

Both results follow the rules for `POST /v1/organizations/plugins/{plugin_id}/versions` in the Claude Enterprise Plugins API, which adds a new version to an organization-owned plugin in a `manual` marketplace. The body takes the same `files[]` and `release_notes` fields as creating a plugin, under the same upload requirements. One rule is added: the manifest's `name` must equal the existing plugin's `name`.

A name mismatch returns `400`, as does any upload that breaks the requirements. A request body over 200 MB returns `413`. The developer restores the manifest `name` to match the plugin, removes the videos to get under the size limit, and sends the upload again with a `write:plugins` key.